**Minimal Python call for classifying a support ticket with Claude?**

Create a client with the Anthropic Python SDK and send the prompt as a single user message. Here, `classification_prompt` is a string that contains the ticket text and asks for a summary and an intent label.

```python
import anthropic

client = anthropic.Anthropic()
DEFAULT_MODEL = "claude-haiku-5-5"

message = client.messages.create(
    model=DEFAULT_MODEL,
    max_tokens=2048,
    output_config={"effort": "low"},
    messages=[{"role": "user", "content": classification_prompt}],
    stream=False,
)
```

The model ID `claude-haiku-5-5` is Claude Haiku 5.5, which at `low` effort handles simple, high-volume requests such as classification. Effort goes inside `output_config`. The call sets `max_tokens` to 2048 and turns streaming off, so `message` holds the full response for parsing.